Managed Devices, Background Checks, and Incident Procedure are the three Red Team Access requirements that a government customer in Anthropic's Cyber Verification Program can satisfy by a different route. That route is a FISMA Authority to Operate accompanied by an annual independent Inspector General assessment against NIST SP 800-53, or an equivalent national scheme. Nothing else is waived, so rules such as Network Egress, Revocation, and Offboarding remain in force. The provision is titled Government Entities.